The **Custom tier** badge sits in the header of the Claude Console's **Rate limits** page, and on Claude Platform on AWS it carries no information about the organization's usage tier (the fixed step that pairs rate limits with a monthly spend cap). Every Claude Platform on AWS organization displays the same badge. A new organization on the Start tier sees it, and so does one that has since moved to a higher tier.